Claude Fable 5.1 (`claude-fable-5-1`) requires 30-day data retention because it is a Covered Model. Zero data retention, abbreviated ZDR, is allowed with it only if Anthropic has expressly authorized that. Otherwise a ZDR organization gets `400 invalid_request_error` in response to its requests. Claude Fable 5 returns the same error to ZDR organizations, so the behavior did not change between the two releases.